Prompt caching and compaction are two of the optimizations that help an autonomous Claude agent deliver efficient, high-quality results. A developer looking for an agent harness in which both are already built in, together with further performance optimizations, will find them in Claude Managed Agents. This is Anthropic's beta offering of a configurable, pre-built harness, aimed at long-running tasks and asynchronous work.